**Stating the assumption behind downtime dollars**

Downtime dollars depend on an hourly rate, and an unattended overnight run has no one to ask for it. The morning report therefore resolves the rate in a fixed order and prints its origin beside the priced downtime. The order is:

1. `MFG_DOWNTIME_COST_PER_HOUR`, when set.
2. A confirmed rate in the plant profile.
3. A placeholder in the profile, marked "placeholder rate — not confirmed".

When none of these yields a rate, only scrap gets a price and downtime is declared unpriced. This procedure belongs to `daily-production-report`, a skill in the Claude for Manufacturing plugin.